**One of my Managed Agents threads came back with `agent.type` set to `"advisor"` and almost no other fields. What is that?**

That is a platform advisor roster entry. In the Claude API's beta Managed Agents sessions, an advisor is a model that the session's primary thread may consult in the middle of a turn. The object, `BetaManagedAgentsAdvisor`, has two fields: `type: "advisor"` and `model`, a string holding the advisor model id.

`"advisor"` is one of three types a session thread's `agent` can have, alongside `"agent"` and `"inline"`. Those two use a model configuration object for `model`, whereas the advisor uses a plain string, so branch on `type` when parsing the thread object that the Archive Session Thread endpoint returns.